**Reply to a colleague scoping an ambitious agent on Claude Managed Agents**

You asked whether your market-analysis idea fits into a single agent definition, and where each part would go. In Claude Managed Agents, the agent object is the saved configuration that sessions run from, and it has nine fields in total. Two are obligatory, `name` and `model`. The other seven are yours to use or skip: `system`, `tools`, `mcp_servers`, `skills`, `description`, `multiagent` and `metadata`. Here is how your wish list maps onto them.

You want the main agent to hand pieces of work to subagents, and you mentioned dynamic workflows and the advisor as later additions. There is no separate field for each of these. All three are configured in `multiagent`, which is an optional object.

Your skill library goes in the optional `skills` array as references. The ceiling is 500 per agent, so the 80 you listed fit with room to spare.

The MCP part is the one to read twice, because it spans two arrays. Server connections are listed in `mcp_servers`, while the MCP toolset is an item in `tools`. That second array is shared: the agent toolset and your custom tools are entries in it too. Your pricing-lookup custom tool will therefore sit next to the MCP toolset in `tools`, and not in `mcp_servers`.

Since only two fields are required, I suggest creating the agent with `name`, `model` and a `system` prompt first, then updating that same agent as each capability is ready.